# Self-test: six conditions that are easy to forget on Claude Platform

**Questions**

1. A Claude Sonnet 4.6 request sets a non-default `top_k`. Is Anthropic's text watermark certain to be present?
2. May any paying organization call `claude-mythos-5-2`?
3. Can a Claude Mythos 5.2 thinking block be reused in an unrelated account?
4. How long does an idle Messages API message thread last?
5. Where do attestation changes show up for a Claude Enterprise organization?
6. Which model did Dreams add on November 9, 2026?

**Answers**

1. No. As of November 3, 2026, text from Claude Mythos 5, Claude Opus 4.7, and Claude Sonnet 4.6 carried the watermark on the platforms listed in "How Claude marks AI-generated content", but Claude Sonnet 4.6 output with non-default `temperature`, `top_p`, or `top_k` might not.
2. No. Claude Mythos 5.2 launched November 9, 2026 only for organizations verified through Anthropic's verification programs, such as the Cyber Verification Program. Built for demanding reasoning and long-horizon agentic work, it cost $8 USD per million input tokens and $40 USD per million output tokens, and required 30-day data retention, with no zero data retention unless Anthropic expressly authorized it.
3. No. At launch, thinking blocks from Claude Mythos 5.2 and Claude Fable 5.2 worked only in the producing account or one linked to it.
4. In the November 2, 2026 beta, where the server held the conversation and later requests sent only new messages, a thread expired 5 minutes after its last request and was deleted within 1 hour of its last use.
5. In the Compliance API Activity Feed, which from November 5, 2026 (beta) recorded attestation changes on the Security posture page in claude.ai Organization settings.
6. Claude Fable 5.2. Dreams was a research preview.